**How to respond to a missing laptop with the Claude Admin API sign_out endpoint**

Anthropic's changelog names two situations for the beta `sign_out` endpoint in the Claude Enterprise Admin API: a laptop goes missing, or an account looks wrong. The steps below follow the first case, in which a member of a Claude Enterprise organization reports a lost laptop.

1. **Identify the member.** The request path contains a `{user_id}` placeholder, which is filled in with the ID of the member whose laptop is gone.

2. **Add the required header.** The endpoint is in beta, and the request needs the `admin-user-sign-out-2026-10-08` header.

3. **Send the call.** A single POST request does the work:

```
POST /v1/organizations/users/{user_id}/sign_out
```

4. **Note what has ended.** The member's sign-in sessions and trusted devices are ended on every browser and device, so the effect reaches beyond the missing laptop to anything else the member uses. The member's OAuth tokens for the organization end as well.

5. **Check three things separately.** The call leaves API keys in place. It does not end cloud sessions that are already running, and it does not end scheduled routines. Anthropic's guidance is to check each of these on its own.

The same endpoint, header and follow-up checks apply when the trigger is an account that looks wrong instead of lost hardware.